**Q: #REF! in my summary tab. No idea where it starts. Can Claude find it?**

Yes. Debugging is one of the jobs of Claude for Excel, Anthropic's Excel add-in for Pro, Max, Team, and Enterprise plans. It locates the root cause of a calculation error and suggests a fix.

With the workbook open, ask in the add-in: "Find the source of the #REF! error in the summary tab." When you already know which cell is failing, name it, as in "Trace why cell H15 is returning #DIV/0." The add-in works across multi-tab workbooks. Check any resulting changes before you finalize your work.